One hundred variations, drawn from seeds 1-100, are to be generated when a user requests them from an artwork built with this skill. For ordinary exploration, the viewer shows which seed number is current, steps through seeds with "Previous" and "Next", picks one with "Random", and accepts a typed seed in a jump input. Since each seed reproduces one version of the art, these controls let a person move among versions. They are listed together as Seed Navigation in the algorithmic-art skill in the anthropics/skills GitHub repository.